An app that imports MCP SDK v1 code without listing the package itself, relying on the peer dependency of the Claude Agent SDK for TypeScript, needs to declare it directly. Release 0.3.340 announced that the v1 peer would give way to MCP SDK v2, `@modelcontextprotocol/server` `^2.3.0`, in a later 0.3.x version no sooner than 7 days afterward. That version removes the v1 peer, so the package to add to the app's dependencies is `@modelcontextprotocol/sdk`.